The capacity pool behind Claude Platform on AWS is not shared with the first-party Claude API, and it is not shared with Amazon Bedrock either. Claude Platform on AWS is the Anthropic-operated offering billed through AWS Marketplace. A customer is not limited to one of these three platforms: workloads can run on more than one of them, with failover from one to another.